The `tres-data-collection-commit` skill in the TRES Finance plugin for Claude Code has two conditions under which Claude stops without triggering a commit, the Tres Finance on-chain data collection job. If `get_viewer`, the TRES MCP tool that verifies authentication, fails, Claude says the TRES MCP is not connected. If the `internalAccount` query returns `totalCount: 0`, no wallets have been onboarded, and Claude points the user to the `tres-wallets-upload` skill.

```graphql
query ListWalletsForCommit {
  internalAccount {
    totalCount
    results {
      id
      name
      identifier
      parentPlatform
    }
  }
}
```